Gabriel is porting a skill upload script to his manufacturing employer's Microsoft Foundry resource. The old script sends its key as `Authorization: Bearer` to `api.anthropic.com`, and he assumes that only the hostname needs to change.

Two more things differ. The Create Skill Version example for Microsoft Foundry puts `/anthropic` before the skill path, and it authenticates with an `api-key` header instead of an `Authorization: Bearer` header:

```bash
curl https://$ANTHROPIC_FOUNDRY_RESOURCE.services.ai.azure.com/anthropic/v1/skills/$SKILL_ID/versions \
    -H 'Content-Type: multipart/form-data' \
    -H 'anthropic-version: 2026-10-21' \
    -H "api-key: $ANTHROPIC_FOUNDRY_API_KEY" \
    -F 'files[]=@/path/to/file'
```

Gabriel sets `ANTHROPIC_FOUNDRY_RESOURCE`, `SKILL_ID` and `ANTHROPIC_FOUNDRY_API_KEY`, then replaces the old authorization line. The `Content-Type` and `anthropic-version` headers and the `files[]` form data stay as they were. The uploaded files must still share a top-level directory with SKILL.md at its root.